"I know what these models cost, I looked last spring," says the developer of a piano-practice feedback app, ready to calculate how much a model switch would save on the Claude API.

The `/claude-api cost-optimize` workflow rules out that shortcut. Per-model prices always come from Anthropic's live Pricing page, never from remembered rates. Two pages are required before any savings are sized: the Pricing page and the platform guide "Optimizing for cost and intelligence". Per-model figures change with each model release, so last spring's numbers may be stale, and where a fetched page differs from a measured figure quoted elsewhere in the workflow, the page wins. The final report lists the pages fetched, with dates, so readers can see how current the estimate is.